# Decision guide: hide, block, map, or rename a model in Claude Code

Administrators who pin models on a third-party provider with `ANTHROPIC_DEFAULT_*_MODEL` variables have four controls that are easy to confuse.

**The picker lists versions you don't want shown: use `modelPicker`.** On Amazon Bedrock and Google Cloud's Agent Platform, `/model` can offer versions older than the pin, even ones not enabled with the provider. With `us.anthropic.claude-opus-4-8` pinned on Bedrock, v2.1.345 or later also offers Opus 4.7 and Opus 4.6 (1M context). Newer versions stay hidden by default unless the session uses or started on one. In managed settings, set `replaceBuiltInOptions` to `true` under `modelPicker` and put the rows you want in `options`.

**Users must not run a model at all: restrict model selection.** A row hidden by `modelPicker` remains selectable by ID, for example through `--model`. The `availableModels` allowlist filters models, matching an alias such as `opus`, a version prefix such as `claude-opus-4-8`, or the full provider-form ID, and ignoring any `[1m]` suffix on either side. It does not strip prefixes such as `us.anthropic.`, so allow a pinned model by listing the value of its variable.

**Claude Code should know which model an ID stands for: use `modelOverrides`.** The context window of a pinned ID depends on the model it matches. A match happens when the ID contains the Anthropic API ID, as `us.anthropic.claude-opus-4-8` does, or when a `modelOverrides` entry maps the model to it. Mapping is also the alternative way to allow a specific model through `availableModels`.

**Only the label or declared features need changing: use companion variables.** `ANTHROPIC_DEFAULT_OPUS_MODEL_NAME` sets the row's display name, `ANTHROPIC_DEFAULT_OPUS_MODEL_DESCRIPTION` replaces the default that begins `Custom Opus model`, and `ANTHROPIC_DEFAULT_OPUS_MODEL_SUPPORTED_CAPABILITIES` lists capabilities.